**Q: Claude read a PDF and I got back `"type": "parts"` with no base64 anywhere. Where did the pages go? Should I open `outputDir`?**

Read the page images from the `ToolResultBlock` content instead. In the Claude Agent SDK for Python, a `Read` output of type `"parts"` describes a PDF whose pages were extracted as images, and its `file` object has no `base64` key:

```python
{
    "type": "parts",
    "file": {
        "filePath": str,
        "originalSize": int,
        "count": int,
        "outputDir": str,
    },
    "firstPage": int | None,
}
```

`filePath` is the PDF, `originalSize` is its size in bytes, `count` is how many pages were extracted, and `outputDir` is the extraction directory. The optional `firstPage` sits at the top level, outside `file`, and gives the document page number of the first extracted page.